**How can I prove end to end that Claude Tag is really getting through my gateway?**

Pick a Slack channel where the gateway's connection applies (a direct message with `@Claude` won't work), open a new thread, and ask for a small read:

```text
@Claude call GET /list-services on https://gateway.example.com and tell me what it returns.
```

Use your own registered address. `GET /list-services` is a route that Anthropic's sample gateway serves.

Then check your side. If the gateway logs subjects and decisions, confirm that the request arrived with a token that passed every check, and that its subject starts with your **Subject prefix**. That prefix has the form `wimse://identity.anthropic.com/org/<your organization ID>/agent/` and is shown in the **Connect a gateway** dialog.